**What is Midpage Legal Research, and do I need anything besides Claude to use it?**

Midpage Legal Research is a plugin listed in the Claude marketplace. Its listing says that it connects Claude to four kinds of US legal material: case law, statutes, regulations and agency guidance. The stated purpose is legal research and litigation work. As for what else you need, the listing sets a condition, which is that "A Midpage account is required." Having access to Claude is therefore not enough by itself, and you should expect to hold an account with Midpage in order to use the plugin.